# Deployment checklist: environments where `addPlugins` won't load a folder

The `addPlugins` option of `reloadPlugins()` in the TypeScript Agent SDK (v0.3.301 or later) loads extra plugin folders into a live session. Correct code can still fail on a particular machine, so check these four conditions on each host.

- [ ] **The Claude Code executable is v2.1.301 or later.** Older executables disregard `addPlugins` and reload only the plugins already in the session, which leaves the new folder out of `result.plugins`. The init message's `claude_code_version` tells you what is running.
- [ ] **Managed settings allow it.** Where an administrator has enabled `disableSideloadFlags`, the call rejects with `reload_plugins add_plugins is disabled by managed settings (disableSideloadFlags)`. Loading the folder requires that administrator to remove the setting.
- [ ] **The sandbox settings are valid.** With sandboxing on, adding folders triggers a rebuild of the sandbox configuration, which stops sandboxed shell commands from writing to them. A failed rebuild rejects with `the sandbox could not be rebuilt to keep shell commands out of this folder`. Verify that the sandbox settings still make up a valid configuration.
- [ ] **The folder exists and its plugin loads.** If it doesn't, the call can resolve without `held: true` while the folder is absent from `result.plugins`, and `result.error_count` is `1` or higher. The session retains the folder despite the error. After the repair, call `reloadPlugins()` again and omit the folder from `addPlugins`.

The second and third conditions surface as rejections. The first and fourth come back as resolved calls, so inspect `result.plugins` after every call that adds a folder.